**Troubleshooting: the Beta token of an MCP tunnel has no Revoke option**

*Applies to:* research preview MCP tunnels in Claude Enterprise whose page in claude.ai shows a **Beta token** or the banner "Use connect tokens for this tunnel". Owners reach that page from **Organization settings > Tunnels**.

*Symptom:* You suspect that someone copied the tunnel's Beta token, and you can't find **Revoke** for it.

*Cause:* Setup tokens and connect tokens have **Revoke** in their three-dot menus, but a Beta token doesn't. Rotation is the action available for it.

*Fix:* An Owner (Owner or Primary Owner) rotates the Beta token. The same Owner then contacts your organization's Anthropic account team. Both actions belong to the response.

*Symptom after the fix:* Tunnel clients have lost their connection.

*Cause:* This is the expected effect. Rotation disconnects any tunnel client that was using the Beta token, so tell the engineer who runs the tunnel stack what is happening.

*Related question:* Only a Tunnels API key leaked, so does the Beta token still need rotating? It does. Once an Owner has revoked the active keys, each tunnel's Beta token counts as exposed, which means the same rotation and the same contact with the account team. Any tunnel whose banner reads "This is a beta tunnel" goes through the beta tunnel steps, and those archive it permanently. A check of each tunnel comes last.

*If that check involves an older release:* For a tunnel on a release before 3.0.0, ask the Anthropic account team for the check, and don't revoke a certificate in the meantime.